**Timeline: the stages a Claude Managed Agents memory store passes through**

Consider a store kept for a garden-planning agent, followed from its first request to its last. Memory store endpoints are in beta and take the header `anthropic-beta: agent-memory-2026-07-22`.

**Stage 1: creation.** A memory store is a container scoped to a workspace, and what it holds outlasts any single session. CreateMemoryStore takes three fields, `name`, `description` and `metadata`:

```http
POST /v1/memory_stores
anthropic-beta: agent-memory-2026-07-22

{"name": "garden-planner", "description": "Planting notes by bed and season"}
```

**Stage 2: filling.** The content lives one level down, in memories. Each memory is a separate text document of at most 100KB.

**Stage 3: attachment.** A session receives the store through an entry in `resources[]`, and this is possible only in the request that creates the session:

```json
{"type": "memory_store", "memory_store_id": "..."}
```

**Stage 4: upkeep.** ListMemoryStores (`GET /v1/memory_stores`) enumerates stores. One URL, `/v1/memory_stores/{memory_store_id}`, serves three more operations: `GET` is GetMemoryStore, `POST` is UpdateMemoryStore and `DELETE` is DeleteMemoryStore.

**Stage 5: retirement.** ArchiveMemoryStore (`POST /v1/memory_stores/{memory_store_id}/archive`) is the sixth store operation, alongside create, list, get, update and delete. After it runs, the store rejects writes and no new session can attach it. The API still permits reads, deletes and redaction (clearing the content of a stored memory version). This stage is one-way, because there is no unarchive operation, so the garden planner's store should be archived only once no future session needs it.